The `refresh` block is a nested array inside the `auth` value of an `mcp_oauth` credential, the OAuth credential that Claude Managed Agents (beta) stores in a vault for an MCP server. Its keys are `token_endpoint`, `client_id`, `scope`, `refresh_token` and `token_endpoint_auth`. The last of these is itself an array, for example a `client_secret_post` type with a `client_secret`. In the PHP SDK it looks like this:

```php
'refresh' => [
    'token_endpoint' => 'https://slack.com/api/oauth.v2.access',
    'client_id' => '1234567890.0987654321',
    'scope' => 'channels:read chat:write',
    'refresh_token' => 'xoxe-1-...',
    'token_endpoint_auth' => [
        'type' => 'client_secret_post',
        'client_secret' => 'abc123...',
    ],
],
```